When a Claude agent finishes its whole job within 50k-100k tokens, it stays under the typical 200k token context limit, and summarizing its history along the way is only extra overhead. For that reason, Claude Cookbook guidance dated November 24, 2025 lists short tasks among the cases where automatic context compaction should be left off. In the Claude Agent Python SDK, that means not using the `compaction_control` parameter, which swaps history for a summary at a token threshold. Opus 4.6 users with longer tasks are directed to server-side compaction.